**If I switch to adaptive thinking, do I get the best of both: a guaranteed tool call and careful reasoning ahead of it?**

You can get the guaranteed call, but not the reasoning ahead of it. Adaptive thinking (`thinking: {"type": "adaptive"}`) is the mode to use when a Claude API request has thinking on and also forces a tool through `tool_choice`. Manual extended thinking supports only `{"type": "auto"}` and `{"type": "none"}`.

Two caveats apply. Some models don't accept forced tool use, so check Anthropic's list under "Forcing tool use" for your model first. And where forcing is accepted, the forced call skips thinking: the response starts with the tool call and contains no `thinking` block. Parsing code should therefore select blocks by `type` and not expect a `thinking` block first.